Loading a local file for a Claude API request in an ESM TypeScript file, where `__dirname` is undefined, depends on what the path is relative to. A file located from the current working directory is read with a bare path, as in `fs.readFileSync("./sample.png")`. A file located from the script itself needs the script's directory, which is derived from `import.meta.url`.

```typescript
const here = path.dirname(fileURLToPath(import.meta.url));
const image = fs.readFileSync(path.join(here, "sample.png"));
```